**We have a mature event handler for Claude API streams. If we enable `eager_input_streaming` on our tools, will new event types show up that we have to support?**

No new types appear. With `eager_input_streaming: true`, the per-tool setting that stops the API from buffering tool input, a tool call produces the same sequence as before: `content_block_start`, then some number of `input_json_delta` events, then `content_block_stop`.

Two things differ. Timing changes, because fragments are sent as they are generated and no longer wait for a whole parameter to be complete. The validation guarantee also changes, because the default check of each parameter before emission is dropped. Your event dispatch can stay as it is, but the code that consumes the accumulated input has to cope with invalid JSON, so validate it against the tool's schema before running the tool.